A platform engineer at an insurance-quote startup keeps the company's Claude API limits in a spreadsheet and copies them into a job scheduler's config. The numbers go stale, since organizations can move to a higher usage tier over time as they use the API.

Claude Platform offers two direct routes. For a quick look, the Rate limits page in the Claude Console (`platform.claude.com/spending/rate-limits`) displays the organization's current limits. For automation, the Rate Limits API lets code read those limits and also set limits for workspaces.

The engineer can have the scheduler fetch limits through the Rate Limits API in place of the spreadsheet, and use the same API to put a workspace limit on an experimental team. The Console page remains the place for a person to check limits by eye.